**Reusing an Opus fallback list for Sonnet doesn't work**

A `fallbacks` list of `claude-opus-5` and `claude-opus-4-8` suits Claude Opus 5.5, but neither ID is permitted when the requested model is Claude Sonnet 5.5 or Claude Sonnet 5.6. In the Claude API, these Sonnet versions hand refused requests only to other Sonnet models, and the same holds for credit-redeeming retries. Use `claude-sonnet-5` for either version, or `claude-sonnet-5-5` when the request started on Claude Sonnet 5.6.